Sales Pipeline for GoHighLevel, a MakeBox plugin for Claude, includes one connector and six skills. The connector is Makebox Ghl, which connects to `mcp.makebox.ai`. The skills, each a named capability with a description of when to use it, are `find-stuck-deals`, `forecast-sales`, `more-gohighlevel-tools`, `plan-next-step`, `show-pipeline-board` and `update-deals`. Five of them concern deals, while `more-gohighlevel-tools` handles the other parts of GoHighLevel.